A developer designing her own onboarding interview for lawyers keeps losing answers because her prompts bundle many requests under one number. She looks at how Anthropic's legal-clinic plugin, in the claude-for-legal GitHub repository, paces its setup.

Its `cold-start-interview` skill caps each turn at 2-3 questions and defines what counts: answerable prompts, subparts included. In its words, "One question with 5 subparts is 5 questions." A single numbered item with five things to answer therefore breaks the limit.

The skill also gives Claude a practical test: can the user answer without scrolling? Questions that don't fit on one screen are too many. Where possible, Claude is to prefer structured tap-through questions, because they require neither scrolling nor typing. The role and integration checks in Part 0 of the clinic interview work that way.